Channel managers are a Claude Tag feature on the Enterprise plan: people named for a Slack channel who get extra controls on that channel's Configure page on claude.ai. An Owner can name them. A Claude Tag admin can too, if that admin's role also sets **Identity & Access** to **Can manage**. For a channel manager, the page adds editable cards: the channel's default model on the **General** tab, plus **GitHub repositories** and **Access bundles** on the **Tools and access** tab.